A schema dict of the shape `{"type": "json_schema", "schema": ...}` keeps its contents in the upgrade from 0.x to 1.x of the `anthropic` Python SDK but gains one level of nesting. On `client.beta.messages.create()` it used to be the value of `output_format=`. Now it is wrapped in another dict under `"format"`, and that outer dict is passed as `output_config`. A call that already sends `output_config`, for example with `effort`, gets the `format` key merged in.

```python
output_config={"format": {"type": "json_schema", "schema": Order.model_json_schema()}}
```